Frustrated by mismatched spreadsheets, a data analyst asks why an aid organization doesn't simply make every clinic record the same things. Kristy Crabtree of the International Rescue Committee (IRC) explained to Anthropic why that isn't in the IRC's power, in a conversation about its Claude pilot in Burkina Faso.

According to Crabtree, ministries of health in different countries are organized in different ways, some more top-down and some more local. What they decide to track could stay static, or it could change rapidly depending on who holds leadership at the local, subnational or national level. As a result, even inside a single country, she said there is no chance for the IRC to change all of the indicators (the measures being tracked) that the Ministry of Health decides to collect, or its means of collecting them.